Farid's team keeps its add-on catalog in a git repository and tags each release. He wants Claude Code pointed at one particular tagged release, and his workaround so far has been to clone the repository by hand and check out the tag.

Claude Code's `/plugin marketplace add` can pin a plugin marketplace directly. A GitHub repository is written as `owner/repo`, and a git repository on any host is written as its full clone URL. Either form accepts `#ref` at the end to pin a branch or tag.

For a GitHub repository at the `v1.2.0` tag:

```text
/plugin marketplace add your-org/plugins#v1.2.0
```

For a repository on another host at `v1.0.0`:

```text
/plugin marketplace add https://gitlab.example.com/your-group/your-marketplace.git#v1.0.0
```

A branch name can go after the `#` in the same way.